Only new output belongs in a mid-job report to Claude. If an earlier block said that steps 1 and 2 of a migration passed, the next block leaves those lines out, names the job ID again, adds what has happened since, and says in words that the job hasn't finished. These rules govern the `content` field of a progress update, the running late result of async tools on the Claude Messages API.

```json
{
  "type": "tool_result",
  "tool_use_id": "toolu_15",
  "content": "Job 8: not finished yet. Steps 3 and 4 passed.",
  "status": "running"
}
```